**If my CLAUDE.md imports AGENTS.md, where do instructions meant only for Claude Code go?**

Put them in `CLAUDE.md`, below the import. The file opens with the `@AGENTS.md` line, which brings in the instructions shared with your other coding tools, and the Claude-specific content follows:

```markdown
@AGENTS.md

## Claude Code

Use plan mode for changes under `src/billing/`.
```

In this example, a `## Claude Code` heading marks off the Claude-only part, and the instruction beneath it asks for plan mode on billing changes. `AGENTS.md` remains the single shared file, while anything that concerns Claude Code alone lives in `CLAUDE.md` underneath the import.